**Why some Claude API calls fail inside a limited sandbox**

Claude Managed Agents, a beta feature that uses the header `managed-agents-2026-04-01`, can run code in a cloud sandbox whose networking is set to `limited`. When that code calls the Claude API, certain requests are rejected with status 400, 403 or 404. The 400 and 403 rejections happen even when the API key is valid.

These sandbox-restriction errors are produced by the Claude API itself. That explains why the most tempting fix has no effect: adding more hostnames to the environment's `allowed_hosts` list does not make the 400 or 403 go away. The field is spelled `allowedHosts` in the Java and PHP SDKs and `AllowedHosts` in C# and Go, and editing it is equally ineffective in each language.

A second tempting fix is worse. Some of the messages end by suggesting a sandbox with full or unrestricted network access, but changing the environment to `unrestricted` networking is the wrong response. In that mode, anything in the sandbox can leave it.

The remedy for a sandbox-restriction 400 or 403 is to relocate the call so that it is made from outside the sandbox.

One kind of 403 belongs to a separate category. If the error names a blocked host, it is not one of the Claude API's sandbox-restriction messages. For that error the environment's networking configuration is the right place to look, and the task is to check which hosts it allows.